Workspaces, storage setup, Safety Case delivery and Safety Case alerts are the four areas where a company serving Claude to its customers on Amazon Bedrock can't follow the general Enterprise Frontier Safeguards (EFS) instructions literally. Those instructions describe Claude Platform. On Bedrock, projects or project-free requests stand in for workspaces, AWS handles storage configuration, misuse-review Cases are delivered solely as files, and S3 event notifications supply the alerts.